An event-ticketing company's backend runs on virtual machines outside its Kubernetes cluster. To let it call a seating-plan agent, an engineer proposes exposing the agent server's port directly on an external address.

A self-hosted Claude Managed Agents server isn't meant to be exposed like that. It speaks plain HTTP on port 8400, and requests from applications carry the server API key. Before any client outside the cluster connects, put a load balancer or ingress that terminates TLS in front of the `cma-server` Service, so outside clients use HTTPS. The proxy has further requirements to meet, such as passing paths and headers through unchanged and passing responses through unbuffered.

Once it is in place, test from outside the cluster, for example from one of the backend machines, with the load balancer's hostname as `<host>`:

```bash
curl -s https://<host>/cma-server/healthz
```

The response is `{"status":"ok"}`.